# Troubleshooting: Claude API spans don't join my application's trace

**Applies to:** OpenTelemetry tracing (beta) with the anthropic Python SDK against the Claude API. Server-side spans are not available on Amazon Bedrock, Google Vertex AI or Microsoft Foundry.

**Expected result.** The SDK's `CLIENT` span for a request, such as `anthropic.messages.create`, has a child of the same name with kind `SERVER`, emitted by the Claude API. That child is delivered to a destination, meaning your backend's OTLP HTTPS endpoint and auth header registered in the Console.

**Symptom.** The destination is registered, yet the `SERVER` span is not nested under the `CLIENT` span.

**How the join works.** The API finds its parent through the `traceparent` request header, laid out as `00-<trace id>-<span id>-<flags>`. The two IDs identify the SDK's span. Within the flags, bit 0 means sampled and bit 1 means the trace ID is random, so `03` sets both.

**Check the header.** Send a request with `with_raw_response`, which produces the same span as a plain `client.messages.create()` but exposes the outgoing headers. Here `client` is an `anthropic.Anthropic()` instance created with a global tracer provider registered:

```python
raw = client.messages.with_raw_response.create(
    model="claude-sonnet-5-5",
    max_tokens=100,
    messages=[{"role": "user", "content": "In one word, what is the capital of France?"}],
)
message = raw.parse()
print(raw.http_response.request.headers["traceparent"])
```

Compare the trace ID and span ID in the output with those of the `CLIENT` span.

**Cause to rule out: another propagation format.** The SDK writes trace context through your application's global propagator, the OpenTelemetry component that serializes trace context into headers. When the rest of your system is configured for a different format such as B3, the Claude API can't read the result.

**Fix.** Add the W3C trace-context propagator alongside the one you already use.